Deepak fixed a loop boundary in five minutes, then spent fifteen more naming a branch, wording a commit message and filling in the pull request description. He does this several times a day and resents the ratio.

Claude Code can take over that whole routine. It handles the full git flow: branches, commits with conventional messages, and pull requests (PRs) with proper summaries. One request covers the fix and the paperwork together:

```
fix the off-by-one, commit with a conventional commit message, and open a PR.
```

When Deepak has already made the change himself, he skips his git client and types a shorter version into Claude Code: "commit this with a good message and open a PR."